Bain & Company entered the Claude Partner Network, the network of Anthropic's partners, with the status of Global Premier partner. The news was published on August 25, 2026, as part of the announcement of a global partnership between Bain and Anthropic. Global Premier is the network's top tier, so Bain joined at the highest level available.